The `provider "anthropic"` block configures the Anthropic Terraform provider (beta). On the Claude API, a basic setup pairs it with a `required_providers` entry and a declared string variable holding the organization ID:

```hcl
terraform {
  required_providers {
    anthropic = {
      source  = "anthropics/anthropic"
      version = "~> 0.3.0"
    }
  }
}

variable "organization_id" {
  type = string
}

provider "anthropic" {
  organization_id = var.organization_id
}
```

Replace the version with the newest minor version on the Terraform Registry.